The team behind a recipe-planning app pins every IAM statement to its production workspace, using an ARN of the form `arn:aws:aws-external-anthropic:{region}:{account-id}:workspace/{workspace-id}`. A developer copies that habit into a new policy for listing where the app's telemetry is exported, and the statement does nothing useful.

On Claude Platform on AWS, those export targets are telemetry destinations, and nearly all their IAM actions are account-scoped. A workspace ARN has no effect on `CreateAccountTelemetryDestination`, `GetAccountTelemetryDestination`, `ListAccountTelemetryDestinations`, `UpdateAccountTelemetryDestination`, `DeleteAccountTelemetryDestination`, `TestAccountTelemetryDestination` or `ListAccountTelemetryDestinationWorkspaces`. The developer should move these actions into a statement with `Resource: "*"`.

Two actions fall outside this rule. `AddTelemetryDestinationWorkspace` and `RemoveTelemetryDestinationWorkspace` apply to the workspace named in the request route.